**Turns in a session with async tools**

A turn in Claude Managed Agents can span several messages when the session uses async tools (beta). Unless a stop ends it, the turn lasts until no script is open. A message that the agent reads before that point continues the turn, so the limits on a turn keep counting across messages.